Jam's MCP is described on Jam's Claude Marketplace listing as "the fast lane between Jam recordings and your dev tools." The workflow it describes starts with a Jam link, which points to a recording. A user drops that link into VS Code, Cursor, Windsurf or Claude. According to the listing, the whole recording then arrives pre-packaged, with the video, the console, the network and the logs all included.